At a property management company, finance lead Sofia asks staff to paste their conversations with Claude in Excel into a shared notebook, so the team can later see how a spreadsheet got changed. Most people forget to do it.

The Claude for Microsoft 365 add-ins can send that record on their own. An organization routes an audit trail to its own infrastructure by configuring a custom OpenTelemetry collector, an endpoint it runs to receive the add-in's records. The trail includes prompts, tool inputs, tool outputs and document references.

Sofia's IT team works with four configuration keys:

- `otlp_endpoint`
- `otlp_headers`
- `otlp_resource_attributes`
- `otlp_attr_max_chars`

The collector endpoint also has CORS requirements (browser rules for cross-origin requests) that the team must meet. This trail is separate from the operational telemetry that the add-in sends to Anthropic, which carries no prompts or responses.